`tool_runner()` is the lower-level SDK function used when a self-hosted Claude Managed Agents worker has to add or replace tools, since `EnvironmentWorker` runs the built-in toolset by default. The tools passed to it are built in two steps: create an `AgentToolContext(workdir=, client=, session_id=)`, then call `beta_agent_toolset(env)` or `betaAgentToolset(env)` on that context, depending on the SDK language. One precaution applies to custom tools: upgrade the SDK that serves the tool before setting `auto` or `always_ask` on it.